**I'm new to post-closing work. How does Anthropic's integration-management skill sort the acquired company's contracts by whether they can be assigned?**

The skill, in the claude-for-legal corporate-legal plugin, has Claude give each contract one of five assignment mechanisms in `--contracts` mode, and the mechanism sets a tier:

- `consent-required`: an explicit clause bars assignment without the counterparty's consent. Tier 1 or 2.
- `coc-provision`: a change of control clause gives the counterparty a termination or consent right that the deal triggers. Tier 3.
- `auto-assign`: nothing restricts assignment, or the contract expressly permits assignment to affiliates or successors. Tier 4.
- `silent`: the contract has no assignment clause. Tier 2.
- `not_reviewed`: the clause could not be read or located, so the contract is flagged for manual review.